Look at who can exec into or start pods in a namespace, and who can edit the workload, config, Secrets, or service account there. If anyone beyond the cluster's controllers and administrators can, directly or through an identity they're able to obtain, that namespace isn't ready for the self-hosted Agent Proxy for Claude Code, which is in public beta. Images must also be pinned by digest. Where these points can't be confirmed, a Linux VM hosts the proxy and the Agent Proxy key stays outside the cluster.